The Idiolect connector, available as a plugin in the Claude marketplace, returns drafts and rewrites for its user. Its listing claims that after the user's voice has been captured from their own writing samples, every draft or rewrite it returns "comes back sounding like you." The claim is conditional on that voice capture having been done first.